Marisol runs a two-person bookkeeping practice and moves between her laptop browser, the Claude desktop app, and her phone during the day. She added a plugin on the web and wondered whether she had to repeat the setup on every device.

She doesn't. A Claude plugin, a package of skills, connectors, commands, and agents added as one unit, is recorded on her account for the organization she's in once she installs it. Its components follow that account. In chat on the web, desktop, and mobile, the plugin's skills, commands, and connectors are available in her conversations. In Cowork, its skills, commands, agents, and connectors load into her tasks the next time she starts one, so after installing she begins a fresh Cowork task to use them.